**One email address, two Claude accounts**

A civil engineer named Tomás has just been invited to his firm's Claude Enterprise organization in the middle of a deadline week. He already has a Claude account that he signed up for himself with the same email, and he has no time to sort out what should happen to it.

He can postpone the decision. The account he created is his personal account, and the one from the Team or Enterprise plan is his organization account. Both can be on one email address. When joining, he can choose **Keep both accounts**: the personal account stays active and nothing changes. To switch between the two, he clicks his initials or name in the lower left corner. If he later wants to move his work into the organization, he starts from Settings > Account.

This freedom to wait applies unless an admin has claimed his account.